**Planning briefing: what a Zoom RTMS integration has to cover**

The anthropics/knowledge-work-plugins repository on GitHub hosts a partner-built Zoom plugin for Claude. Its RTMS lifecycle-flow document lays out everything between the start of a meeting, webinar or Video SDK session and live media streaming: the webhook, a signaling WebSocket handshake, a media WebSocket handshake, the Client Ready message, media data, heartbeats and cleanup. Four planning points follow from it.

**App type depends on the product.** For Meetings or Webinars, use a General App with OAuth. For Video SDK, use a Video SDK App with an SDK Key and Secret. The protocol after connecting is identical in all three cases.

**Five kinds of media can arrive.** Each has its own message type number: 14 for audio, 15 for video, 16 for share, 17 for transcript and 18 for chat. The app can sort incoming data by that number.

**Control-plane actions are optional.** While a stream is running, an app may use `EVENT_SUBSCRIPTION`, `VIDEO_SUBSCRIPTION_REQ` or `STREAM_CLOSE_REQ`. None of the three is a required step of the flow.

**Shutdown needs handling.** The lifecycle finishes with a `.rtms_stopped` event for the meeting, webinar or session. At that point the app closes its sockets, signaling and media, and performs its cleanup.